**Same prompt, different outcome**

A case that passes on one run of a Claude app's eval may fail on the next, because model output differs from run to run. Running each prompt several times narrows the estimate, with outcomes logged as how many of N attempts passed. Small sets and roomy budgets are where this is especially worthwhile. One limit applies: if all attempts share a generated artifact that was built once, variance from the build is never re-sampled and stays. These repeated attempts are called reps.